Emergent's integration of Claude went quickly at the API level. "The API integration was straightforward—we had it running in production within two days," said CEO and co-founder Mukund Jha in Anthropic's case study. The study breaks the technical integration into three parts: two days for initial setup, one week to fully optimize prompts, and two weeks to restructure the entire agent architecture around Claude's capabilities.